A newsroom's research agent is midway through a long session when it loses both its archive search and its photo library tools. The conversation continues, but every new turn begins with two connection errors, and both servers look healthy from outside.

This pattern fits an organization-level change in Claude Managed Agents (beta). An admin can turn off the MCP connector, which links agents to Model Context Protocol servers, in the Claude Console (the setting is not available on Amazon Bedrock). Existing sessions survive the change but run without their MCP tools. At the start of each turn, the session emits one `mcp_connection_failed_error` per MCP server, which accounts for the pair of errors.

The same error type also covers network errors, timeouts and non-authentication HTTP failures, so the developer should confirm with an admin. Creating a new session for this agent would fail while the connector is off.